**Questions and answers: AWS identity in the Bedrock event stream for Managed Agents**

*How does a client authenticate to the beta Stream Events endpoint on Amazon Bedrock?*
Anthropic's example request is signed with AWS Signature Version 4, often shortened to SigV4. With curl, the option is `--aws-sigv4 "aws:amz:$AWS_REGION:bedrock"`.

*What does that signing string contain?*
After the fixed prefix `aws:amz` come the AWS region and then the service, which is `bedrock`.

*Where do the AWS keys go?*
They go in curl's `--user` option, written as `--user "$AWS_ACCESS_KEY_ID:$AWS_SECRET_ACCESS_KEY"`. The session token travels separately, through `-H "x-amz-security-token: $AWS_SESSION_TOKEN"`.

*Does the region appear anywhere else?*
Yes. It is also part of the hostname. The GET request goes to `https://bedrock.$AWS_REGION.amazonaws.com/anthropic/v1/sessions/$SESSION_ID/events/stream`, so a single `AWS_REGION` variable feeds both the address and the signature. The session whose events are streamed is chosen by the ID in the path.

*Do AWS identities show up in the events themselves?*
They do in the example `user.message` event, which represents a user message in the session conversation. Its `sent_by` object has `"type": "role_actor"`, meaning an IAM role, along with the `arn` value `arn:aws:iam::111122223333:role/ExampleRole` and the `role_id` value `AROAEXAMPLEID`.

*Which Anthropic headers accompany the AWS credentials?*
The example request adds `anthropic-version: 2026-10-21` and `anthropic-beta: managed-agents-2026-04-01`.